A write to a Claude organization's IP allowlist through the beta Admin API can conflict in two ways, both returning 409. If some other change to the organization was underway at that moment, a pause of a few seconds followed by the same request is the solution; the code is `ip_allowlist_busy`. If the version in your request differs from the stored list's version, fetch the current list, redo your edit on it, and submit the result; that code is `ip_allowlist_version_mismatch`.